**If a chat starts on desktop and continues in a browser, what does `source.client` say?**

In prompt frames and tool call frames, Inference hooks (Claude Enterprise only) normally report the app that sent the user's latest message, so expect `"web"` after the switch. A file frame reports the app that uploaded the file instead. The values your AI security server can see are `"mobile"` for a phone or tablet app, `"desktop"` for a desktop app, `"web"` for a browser page (a phone's included), `"cli"` for a command-line tool, and `"ide"` for a code editor extension. The field is `null` or absent when the app is unknown or is none of these.